**After we applied the Terraform for Claude's Enterprise Frontier Safeguards storage, our bucket has several inventory jobs named anthropic-something. What are they, and where does their output go?**

The Enterprise Frontier Safeguards (EFS) Terraform setup file creates four S3 Inventory configurations. Each runs daily, writes Parquet, and covers all object versions (`included_object_versions = "All"`). The reports are delivered to the same bucket that they describe.

| Name | Prefix inventoried | Destination prefix |
|---|---|---|
| `anthropic-slab` | `slab/` | `inventory` |
| `anthropic-media` | `media/` | `inventory` |
| `anthropic-safeguards-slab` | `safeguards-data/slab/` | `safeguards-data/inventory` |
| `anthropic-safeguards-media` | `safeguards-data/media/` | `safeguards-data/inventory` |

Anthropic's maintenance role reads these reports, and lifecycle rules expire them after 14 days. All four configurations are marked `prevent_destroy` in Terraform.